`$POSTGRES_USER` and `$POSTGRES_DB` are set by the container, so they stay untouched in the Docker Compose backup test for self-hosted Claude Managed Agents. Change only the backup and backup key paths. With the stack still running, run this from its Compose directory to recreate `${POSTGRES_DB}_restored` and load the decrypted backup into it:

```bash
docker compose exec -T postgres sh -c 'psql -U "$POSTGRES_USER" -d postgres \
    -c "DROP DATABASE IF EXISTS ${POSTGRES_DB}_restored" -c "CREATE DATABASE ${POSTGRES_DB}_restored"' \
  && age -d -i cma-backup.agekey cma_server-<old-version>.dump.age \
  | docker compose exec -T postgres sh -c 'pg_restore -U "$POSTGRES_USER" -d "${POSTGRES_DB}_restored" --no-owner --exit-on-error'
```

Don't start a server on that database.